Removing someone from a workspace through the Claude API requires knowing two identifiers: which workspace is meant and which user is leaving it. Both values are strings and travel in the URL path. The workspace's ID fills `workspace_id` and the user's ID fills `user_id`, the two path parameters of the beta Delete Workspace Member endpoint. With sample IDs in place, the request line reads:

```
DELETE /v1/organizations/workspaces/wrkspc_01AbCdEfGhJkLmNpQrStUvWx/members/user_01WxYzAbCdEfGhJkMnPqRsTu
```